**How long to wait after Compliance API rate limiting**

After the Claude Compliance API refuses a request with 429, the wait comes from the response itself. Here the window resets 23 seconds after the response date, yet the client should pause for 25:

```http
date: Tue, 21 Apr 2026 14:38:02 GMT
retry-after: 25
anthropic-ratelimit-requests-reset: 2026-04-21T14:38:25Z
```

Such a gap is a small safety margin, so follow `retry-after` over the reset timestamp. An intermediary can strip that header. Without it, use exponential backoff that starts from 1 second and doubles to a maximum of 60 seconds.